# Forking a conversation in Claude Tag

Claude Tag is Claude working inside Slack. Besides ordinary requests, it understands commands, in which `@Claude` is followed immediately by an exact word that starts with `!` and runs a fixed action. One of these commands, `!fork`, takes the conversation from one thread and continues it in a new Slack thread.

Forking suits discussions that have outgrown the thread where they began. A bug report may turn out to belong in the channel of the team that owns the code. A request may be something another team should pick up. A side question may be substantial enough to deserve a thread of its own.

Two conditions apply to the place where the command is sent. It must be sent from inside a thread that Claude is already part of, and that thread must be in a public channel.

Once the command runs, Claude opens the new thread by posting a top-level message in the channel where the conversation will continue. That message does two jobs: it links back to the original thread, and it carries the prompt that the person typed with the command. Claude then carries on in the replies beneath it.

The new conversation does not begin from nothing. It has the original thread as background, so the people who pick it up don't need anyone to explain the history again before work resumes.

The commands that Claude understands can differ between workspaces, because a command can be enabled for some and not others. Sending `@Claude !help` returns the list for the current workspace.